**`is_allowed()` and WebSocket URLs**

`is_allowed()` (TypeScript: `isAllowed()`) is the check in Anthropic's example URL policy for the beta browser toolset in the Python and TypeScript SDKs. It accepts `about:blank` plus listed hosts over `http` and `https`, so it refuses any URL starting with `ws://` or `wss://`. Before giving it a WebSocket URL, change `ws://` to `http://` and `wss://` to `https://`. The scheme test responsible is the last line of this Python example:

```python
import re
from urllib.parse import urlsplit

ALLOWED_HOSTS = ("example.com", "iana.org")
SCHEME_PREFIX = re.compile(r"[a-z][a-z0-9+.-]*:", re.IGNORECASE)


def is_allowed(url: str) -> bool:
    # An example, not a production policy.
    if url.lower() == "about:blank":
        return True
    with_scheme = url if SCHEME_PREFIX.match(url) else f"https://{url}"
    try:
        parts = urlsplit(with_scheme.replace("\\", "/"))
    except ValueError:
        return False
    host = parts.hostname or ""
    listed = any(host == name or host.endswith(f".{name}") for name in ALLOWED_HOSTS)
    return parts.scheme in ("http", "https") and listed
```